An administrator deploys the local Microsoft 365 connector through managed configuration, but it never shows up in the settings of Claude Desktop on 3P. The cause is that the app dropped the connector's entry while parsing the configuration. To confirm this, search the app's main log for a line that names the rejected entry. That log is `main.log` in the Claude Desktop logs directory, which also holds `mcp-server-office365-builtin.log`, the connector's separate file for sign-in and Microsoft Graph errors.